**Decision guide: does server-side fallback suit this workload?**

Server-side fallback has the Claude API rerun a refused request on a fallback model within one call, enabled through the `fallbacks` field. These questions settle whether it fits.

*Which API and platform are you on?* The feature exists only on the Messages API, in beta, through the Claude API or Claude Models on Google Cloud (Anthropic managed). A Managed Agents application can't use it and handles the refused turn another way.

*Which model do you request?* The supported Opus versions are Claude Opus 5, 5.5 and 5.6, and the Sonnet versions are Claude Sonnet 5.5 and 5.6. Claude Fable 5, 5.1 and 5.2 qualify, as do Claude Mythos 5.1 and 5.2. For an unlisted model or platform, use client-side fallback, where the SDK does the retry.

*How sensitive are you to a slow start?* When the first model refuses before writing anything, the wait for the first byte includes that declined attempt.

*Do you depend on exact settings?* A fallback model may not support the effort level, thinking type or fast mode in your request. It then runs with its own default, and the request doesn't fail, so an error handler won't catch the difference.

*Do you use the SDK's beta tool runner?* Its default is a message thread, and on threads the API might skip a fallback model.

*How do you track spend?* A request that falls back involves more than one price list, since each attempt is charged at the rates of whichever model ran it.